**How do I get the first OAuth tokens for an MCP server?**

*The Claude Managed Agents vault credential asks for `access_token` and `refresh_token`. Does Anthropic hand those to me when I create it?*

You bring the initial tokens yourself. How you obtain the first access and refresh tokens depends on the MCP server, so follow that server's own documentation. Once you have them, store them in a vault (the Managed Agents credential store) as an `mcp_oauth` credential: the access token goes in `auth.access_token`, and the refresh token goes in the `refresh` block alongside `client_id`, `token_endpoint` and `token_endpoint_auth`. From then on, Anthropic auto-refreshes through `refresh.token_endpoint` before the tokens expire.